**Q: Beginner question. Every message to my chatbot first passes through a small step that picks which handler should answer it. That step runs constantly and users notice any delay. Which Claude model suits it?**

Use Claude Haiku 5.5. The step you describe is called routing, and it's one of the jobs this model is meant for: it is the fast, low-cost option for high-volume, latency-sensitive work. Classification, extraction and sub-agent tasks belong to the same group.

Claude Haiku 5.5 is the current Haiku and the default choice when someone simply asks for "Haiku". It succeeds Claude Haiku 4.5, which is still served as the previous generation. If you borrow sample code written for Claude Haiku 4.5, check it first: `budget_tokens`, assistant prefill and non-default sampling parameters all return a 400 on Claude Haiku 5.5.